**We already have a JWT for our Denodo setup. Am I right that I can just paste it into the Denodo MCP Connector, and that automatic refresh is an optional extra rather than something I'm forced to set up?**

Yes, that is how the OAuth bearer token mode of the Denodo MCP Connector works. In this mode you paste a static JWT as the bearer token that the connector uses when it links Claude Desktop to your Denodo MCP Server. Automatic refresh is optional: if you want it, the connector supports it via a refresh token grant, and you can also use the pasted JWT without it. Bearer token mode is one of three authentication modes the connector offers, alongside Basic Auth with username and password and the OAuth Authorization Code flow.